**What is "Anthropic-managed git", and does it only cover the `git` command?**

Anthropic-managed git is the git access that claude.ai sets up for a Claude Code session. It applies on runners started with the flag `--use-anthropic-git-proxy` or with the setting `CLAUDE_RUNNER_USE_GIT_PROXY=1`.

In a session that uses it, the self-hosted Agent Proxy relays the session's GitHub traffic to Anthropic, and Anthropic makes each request using the session's Anthropic-managed git access. It isn't limited to `git`. It also works for `gh` and for any other program in the session that trusts the proxy's interception CA, the certificate authority whose key lets the proxy decrypt sessions' requests.